**The environment key error in a self-hosted worker**

The environment key is named in the error that a self-hosted Claude Managed Agents (beta) worker reports when it has neither a usable work item secret nor an environment key. The worker exits and runs no tool calls. A worker too old to run on the per-session secret alone exits the same way. Despite the wording, don't add the key to the sandbox. Check two things: that the worker's version is recent enough, such as `ant` CLI 1.32.0 or later, and that the secret reaches the sandbox.